**Q: A colleague who owns one of our tools thinks that adding an API key to Claude Tag drops the key into Claude's working environment. Is that how it's delivered?**

No. A Claude Tag connector credential, such as an API key that lets Claude act in a tool from Slack channels, is injected at a network proxy that sits outside the agent's sandbox. The agent that uses it is org-managed, and the connector belongs to the agent identity rather than to a person.

The scope of the key still matters. Anyone in a channel where the connector applies can use it through Claude, so ask for a dedicated account that is limited to read-only access or to the specific project.